**Q: Would dropping from Claude Opus 5.5 to Claude Haiku 5.5 shrink how much text I can send or get back?**

The token limits stay the same. Claude Haiku 5.5 has a 1M-token context window and a 128K maximum output on the synchronous Messages API, matching Claude Opus 5.5. It also shares the June 2026 reliable knowledge cutoff and the `medium` default for the effort parameter on the Claude API.

Price is where they part. Haiku 5.5 is priced from $0.10 input / $0.50 output per million tokens, so read those as starting figures; Opus 5.5 costs $4 / $20.

Thinking is labeled differently as well. Haiku 5.5 offers adaptive thinking, where the model decides how much to think, and it is listed as "Adaptive" without the "always on" qualifier that Opus 5.5 carries.